An AI agent that needs to receive mail as well as send it needs an address of its own that lasts. According to Bird, Claude can obtain such a durable email address for its agent with a single call and reply to the messages that come in, using the Bird plugin from the Claude marketplace. Bird presents this as a case of Claude owning a communication endpoint rather than only sending messages through one.